**`title` and `context` on a custom content document**

`title` and `context` are fields that a custom content `document` block in the Claude Messages API can carry at the same level as `source` and `citations`. The `title` names the document. The `context` holds information about the document that will not be cited from. A custom content document is one whose source is a list of developer-supplied blocks, each of which is a citable chunk.

```json
{
  "type": "document",
  "source": {
    "type": "content",
    "content": [{"type": "text", "text": "First chunk"}]
  },
  "title": "Document Title",
  "context": "Context about the document that will not be cited from",
  "citations": {"enabled": true}
}
```